A theatre company's program-notes generator is switching to a new Claude API key. An administrator describes it as a service account key scoped to the whole organization, and the C# developer wonders how a request would indicate which workspace it is meant for.

A request header carries that information. When the API key is a personal or service account key scoped to the organization, requests sent through the Anthropic C# SDK need the workspace ID in the `anthropic-workspace-id` header. The condition has two parts: the key is of the personal or service account type, and its scope is the organization.

The developer therefore asks the administrator for the workspace ID along with the key. The key goes into `ApiKey` or the `ANTHROPIC_API_KEY` environment variable, and the workspace is selected through the per-request option that the C# SDK offers for this purpose.